Running `ant auth login --scope org:admin` yields an OAuth access token with the `org:admin` scope, and a workload identity federation rule can supply such a token as well. A token from either route satisfies the authentication requirement of List Federation Rule Workspaces in the Claude API (`GET /v1/organizations/federation_rules/{federation_rule_id}/workspaces`). That endpoint does not accept Admin API keys, so one of these two routes is how a caller obtains its credential.